Five people write for a furniture company, and the content director can tell who wrote what because each sounds different. Everyone agrees the company has a recognizable way of speaking, but nobody has written it down in a form that writers can be held to.

The Brand voice plugin for Cowork targets this gap. It was built by Tribe AI and was among the new pre-built plugins that Anthropic announced on February 24, 2026. Plugins turn Claude into specialized agents for a role or department. This one works from material the company already has: it analyzes existing documents, marketing materials, and conversations, then distills the brand's voice into clear, enforceable guidelines. For the director, the inputs would be what her team has already produced, and the output would be the written guidelines that she lacks.